Monday's report at a pet-insurance company says the proxy migration is finished, because the tunnel client's log shows `relay authenticated` for every route name. The claims assistant depends on this MCP tunnel in Claude Enterprise, and the network team plans to block direct outbound traffic on Friday.

That log line comes from the Verify connection checks, and it shows only that Anthropic accepted the connect token. It can't distinguish between paths. If the tunnel client was never given the forward proxy's address, it goes straight to Anthropic and passes those checks anyway. The fault appears later: the connection drops once the egress policy or the network team shuts the direct route.

Before Friday, the developer should run the tunnel client's `doctor` command, which shows how the client connects, and ask the network team to leave the direct route open until that check passes.